To use your own encryption key with a Claude Platform on AWS workspace, prepare a single-region AWS KMS key in that workspace's account and region, and give the service principal `aws-external-anthropic.amazonaws.com` access in the key policy. A key held in Azure Key Vault or Google Cloud KMS won't do, as only AWS KMS is accepted. The feature is called customer-managed encryption keys, or CMEK.